**`betas_disabled` with `switch` on**

Fatima, an endpoint engineer at an energy company, has confirmed that the provider's review is enabled on her test machine. The logs still say a request for it was skipped.

In the Claude Desktop diagnostic report, a `not_requested` line with reason `betas_disabled` and `switch` set to `on` means that **Server-side Auto mode checks** is on, but something else overrides it. The device's own Claude Code managed settings or a compliance policy turn experimental betas off, and that takes priority. Fatima reads the lines that come after it. If a `requested` line follows, the session did ask the provider for the Auto mode review, and she can ignore the earlier line. If none follows, she checks whether the device's Claude Code managed settings set `CLAUDE_CODE_DISABLE_EXPERIMENTAL_BETAS`.